Message-level `created_at`, in the `chat_messages` array that the Claude Compliance API's Get chat messages endpoint returns for a Claude Enterprise chat, has one meaning per role. With `role` set to `user`, it is the time the message was sent. With `role` set to `assistant`, it is the time Claude finished generating the message, so it is not a start time. The array is sorted by this field.